**Q: Where in the corporate-legal profile do I find the escalation chain, the closing checklist location and the Datasite connection?**

They sit in three different groups of the profile map shown by `/corporate-legal:customize`, a skill of the corporate-legal plugin in Anthropic's anthropics/claude-for-legal repository.

The escalation chain is under **People**, together with the deal team, the board secretary and the entity management owner. The closing checklist location is under **Workflow**, which also covers matter workspaces (deal rooms) and the VDR watcher cadence. Datasite is under **Integrations**, which records the status and fallbacks for Box, Intralinks, Datasite, CT Corp and Slack.